Average handle time rose in one customer pilot of an AI-assisted support tool, and the explanation given was that agents were now solving the hard contacts they would normally have transferred away. Jack Hutton offered this account in Anthropic's case study. The tool in that pilot was Amazon Q in Connect, the customer service assistant that Amazon Connect powers with Claude.